An account manager jots down what she uses AI for and ends up with three words: writing, research, emails. Looking at the page, she realizes it tells her nothing about where the tool helps or fails.

Claude Academy's AI Capabilities and Limitations course anticipates this in its exercise "Mapping Your Current AI Use", where learners list 4–6 tasks they used AI for in the last two weeks. The instruction is to be specific. The course's own contrast shows the standard: "drafted a client email explaining a project delay" tells you something, and "Writing" doesn't. She would rewrite each one-word category as the actual job she did, for example "summarized notes from a renewal call". The detail matters because every later exercise in the course builds on this list.